**Reachable, but waiting for a login**

Product manager Ollie added his team's hosted planning tool to Claude Code so Claude could read the roadmap. The status check showed a warning, and he was about to report to IT that the service was down.

The service is up. It is an MCP (Model Context Protocol) server, a source of extra tools for Claude Code, and `claude mcp list` reported:

```text
! Needs authentication
```

That status means Claude Code can reach the server, but the server wants credentials. They take the form of a browser sign-in or a token passed with `--header`. A server that didn't respond at all would show `✘ Failed to connect` instead. Ollie's next step is to supply what the server needs, either by completing the browser sign-in or by passing a token with `--header`. Running `claude mcp list` again lets him look for `✔ Connected`, the ready-to-use status.